Thinking blocks from earlier turns can outlast the setting that produced them. When a later Claude API request has thinking off, blocks that the application sends back from previous turns can still stay in the context. While they stay, they can be billed as input. Switching thinking off is therefore not a way to be sure that old reasoning has left the conversation.